A marketing analyst asks Claude in Slack to read a trade publication's page, and the reply includes the words "blocked by the network egress proxy". The admin allowlists the site's hostname, the analyst tries again, and the same message comes back.

In Claude Tag, Anthropic's Claude for Slack, that exact message has a particular origin when the channel runs in an Anthropic-hosted environment: it comes from Claude's built-in fetch tool, which Claude uses to open pages. A domain entry, the setting that allowlists a hostname for requests passing through Agent Proxy, doesn't clear it. Pages opened with the fetch tool follow the network access setting of the environment, meaning the compute configuration that the channel's sessions run in. The admin's fix is to give the channel an environment whose network access allows the publication's host.